**Design note: comparing a Plugin rollout across child organizations**

*Goal.* A parent organization on Claude Enterprise wants one overview of which members certain organization-owned Plugins are for in its linked organizations. The data comes from the Plugins API endpoint `GET /v1/organizations/plugins/{plugin_id}/installation_settings`.

*Selecting the organization.* The tool uses one key created for all of the parent's linked organizations, with the `read:org_audit` scope. A `read:compliance_org_data` key created the same way would also serve while the Compliance API is enabled. Each request names the child in `organization_id`, by UUID or by `org_`-prefixed ID. Keys of other kinds are confined to their own organization's ID, so they were ruled out. Should the key have no organization of its own, `organization_id` is mandatory in every request.

*Data model.* Rows are keyed on the `target` object of each setting. A target of `type: "organization"` covers all members and represents the Plugin's organization-wide setting. A target of `type: "rbac_group"` is one RBAC Group's own setting, and its `rbac_group_id` becomes part of the key.

*Missing rows.* The list contains the organization-wide setting and each group's setting, but the first of these is absent while a Plugin inherits its marketplace's default. The overview therefore displays "inherits marketplace default" in that case and does not raise an error.

*Two views.* The summary view sends `target_type=organization` to receive just the organization-wide setting. The detail view sends `target_type=rbac_group` for group settings. Omitting the optional parameter returns both kinds together.